**Short checklist, please: how do I make sure my `org:admin` token reaches only Anthropic's API when I use Terraform?**

There are two steps for the beta Anthropic provider on the Claude API. First, after the `ant` admin login, set the profile's base URL explicitly. A profile that already existed holds on to the URL from its first login.

```sh
ant profile set base_url https://api.anthropic.com --profile admin
```

Second, look at `ANTHROPIC_BASE_URL`. If that variable names a proxy or gateway, the provider can send the admin token to that address, so strip it from each Terraform command:

```sh
env -u ANTHROPIC_BASE_URL terraform plan
env -u ANTHROPIC_BASE_URL terraform apply
```

The prefix belongs on every Terraform command you run, `destroy` included.